An engineer on a podcast editing product searches the Anthropic Python SDK for a method that starts a customer's billing approval and finds none. Her fallback idea is to pack every approval detail into a browser URL.

Linked billing, in beta on the Claude API, uses a pushed authorization request: a JSON POST to `https://auth.claude.com/v1/oauth/par`. It delivers the approval's details from her back end instead of through the browser, and the response holds a `request_uri`.

No Anthropic SDK covers `auth.claude.com`, so she calls it over HTTP. In Python, `httpx2` comes with the Anthropic SDK:

```python
import httpx2

response = httpx2.post(
    "https://auth.claude.com/v1/oauth/par",
    json=body,
    timeout=10,
)
request_uri = response.json()["request_uri"]
```

Here `body` is a dictionary of the approval's fields, such as `client_id`, `scope`, `state`, and `user_profile_id`. She passes the `request_uri` along when redirecting the browser to approve.